A support team's transcript viewer, built by Wen, shows customer messages and agent replies from Managed Agents sessions on Amazon Bedrock. It leaves out operator-level instructions that were added partway through a conversation, so the agent's change of behavior looks unexplained.

Those instructions are `system.message` events. Each is a mid-conversation system message whose content is appended to the session as a `role: "system"` turn. Wen can fetch them with the beta List Events endpoint:

```
GET /anthropic/v1/sessions/{session_id}/events?types[]=system.message
```

Rendering them is simple because `content` is text-only. Every block has `type: "text"` and a `text` string of at least 1 character. The viewer must not assume a timestamp, however: `processed_at`, the time the system message was processed, is omitted while the event is queued.